After an upgrade to frontier Claude models, Claude Platform can reject settings meant for an older generation, manual thinking budgets being one example. Performance can also degrade when a prompt holds conflicting instructions such as "always refund within policy" and "never issue refunds without escalation", since these models follow instructions better and can take both more literally. Needlessly long reasoning chains can be learned from few-shot examples built around an older model's failure modes. Anthropic's September 2026 article "Reducing cost and improving performance with Claude Platform" names these anti-patterns dated configuration, contradictory rules and stale examples.